**I'm splitting our Claude tagging rollout into "automate" and "ask an owner." What lands in the second column?**

Start with creation: the Admin API's project tags beta can't create tag keys, and it can't create projects. Beyond that, an organization owner handles these jobs on the claude.ai tags page at https://claude.ai/admin-settings/tags:

- archiving or restoring a tag key
- archiving or restoring a value on a key's list
- switching a key between **Predefined values only** and **Any value**
- making a key required on newly created projects
- allowing a key on chats and sessions, or requiring it on new ones

Your automation column gets reading keys, values and project tags, adding values to a key's list, and setting or removing tags on projects.